**Could I poll the Compliance API to stop labeled files from being uploaded?**

*My plan: watch for uploads with a certain Purview label and reject them.*

That's a job for a different feature. To allow or deny uploads by Microsoft Purview sensitivity label, use label checks in Inference hooks.

Claude's Compliance API plays a reporting role here. It shows the labels that a file had at upload, through the `purview_sensitivity_labels` field in Get file metadata, in the `files` entries of Get chat messages, and in upload activities in the Activity Feed. That reporting is in beta for Claude Enterprise organizations and suits reviewing what was uploaded. Put the allow-or-deny decision in Inference hooks.